A pre-tool-use hook in Claude Code is code that runs before Claude takes an action, and it has the power to block that action. With a hook guarding the main branch, for example, an attempt by Claude to push to main is stopped by the hook. This is real enforcement. A rule written in CLAUDE.md, the guidance file Claude loads at launch, amounts to a request that Claude usually honors, while the hook applies even in the case where Claude goes ahead and tries the action.